Brendan MacLean is the principal developer of Skyline, the open source protein analysis software maintained at the University of Washington's MacCoss Lab. He is a Claude Developer Ambassador, and his lab is part of Anthropic's Claude for Open Source program. Anthropic's article "Onboarding Claude Code like a new developer: Lessons from 17 years of development" describes how he applied his method for onboarding new developers to Claude Code.